**`stream.screenshotShareView` (Zoom Video SDK for Web)**

`screenshotShareView()` takes a screenshot of the active screen share in the Zoom Video SDK for Web and returns it as a blob. It is an awaited method on the media stream from `client.getMediaStream()`. The blob becomes a visible image when it is passed to `URL.createObjectURL(blob)` and the resulting URL is set as the `src` of an `img` element. This example comes from the partner-built Zoom plugin in anthropics/knowledge-work-plugins:

```javascript
const blob = await stream.screenshotShareView();

const url = URL.createObjectURL(blob);
const img = document.createElement('img');
img.src = url;
document.body.appendChild(img);
```